**Q: Quick check: for raw data in the Zoom Video SDK on Linux, heap memory mode goes on all three streams, not only video?**

Correct. The Video SDK for Linux guide in the partner-built Zoom plugin (anthropics/knowledge-work-plugins) says to always use heap mode for raw data, and it sets the mode separately for video, share and audio. All three fields belong to `ZoomVideoSDKInitParams`, the structure passed to the SDK's `initialize` call, and each takes the value `ZoomVideoSDKRawDataMemoryModeHeap`.

```cpp
ZoomVideoSDKInitParams init_params;
init_params.videoRawDataMemoryMode = ZoomVideoSDKRawDataMemoryModeHeap;
init_params.shareRawDataMemoryMode = ZoomVideoSDKRawDataMemoryModeHeap;
init_params.audioRawDataMemoryMode = ZoomVideoSDKRawDataMemoryModeHeap;
```